Should a request with an edited history be rejected with a 400 error, or should the Claude API drop the affected thinking blocks? A developer using a model with preserved thinking can choose. The situation arises when a thinking block fails the prefix check because the `system` prompt, the `tools` or a prior message is no longer what it was. Before picking the drop, keep in mind that it carries a cost. The choice is made with `prefix_mismatch_behavior`.